Priya is the only backend developer at a tutoring company, and she has been asked to connect its scheduling service to Zoom. Her first sketch has three separate pieces of plumbing: one to obtain and manage tokens, one to listen for notifications from Zoom, and one to make API requests. She wonders whether a library already covers all three.

Zoom Rivet does, according to the rivet-sdk skill in the partner-built Zoom plugin for Claude (GitHub repository anthropics/knowledge-work-plugins). The skill says Rivet wraps three concerns into one module client: auth/token orchestration, a webhook receiver with event dispatch, and typed REST API endpoint wrappers. These match Priya's three pieces one for one. She can choose a module client such as `TeamChatClient`, receive events through its `webEventConsumer`, and call Zoom through `client.endpoints.*`.